**Customers keep emailing me for an OAuth client before they can hook my MCP server up to Claude. How do I make that step go away?**

Add support for either Client ID Metadata Documents (CIMD) or Dynamic Client Registration (DCR) to your authorization server. With one of those in place, a customer who adds your remote MCP server to Claude as a custom connector can connect without first registering a client with you. Under CIMD, Claude identifies itself with a metadata document hosted by Anthropic, and under DCR it registers itself as a client dynamically. If you implement DCR, note that the `/register` endpoint takes `application/json`, while the `/token` endpoint has to accept `application/x-www-form-urlencoded`, so one body parser may not cover both.